**Message Threads and compaction**

Message threads (Claude Messages API beta, header `message-threads-2026-08-12`) store an append-only conversation on the server and don't support compaction, including compaction on demand. A request with `thread` returns a 400 if it sets the `compaction` parameter, or if it sends a `compaction` block with the `compact-2026-09-04` beta header. To compact, write a summary in your own code and send it as an ordinary message in a new create request, with `system`, `tools` and:

```json
"thread": {"type": "create"}
```